A user has just typed an answer into Rafael's desktop assistant, and his Model Context Protocol (MCP) client must deliver it to the right waiting job and the right question. In the persistent workflow example of MCP proposal SEP-2322 (created 2026-02-03), the client sends `tasks/input_response`:

```json
{
  "jsonrpc": "2.0",
  "id": 4,
  "method": "tasks/input_response",
  "params": {
    "inputResponses": {
      "echo_input": {
        "action": "accept",
        "content": { "input": "Hello World!" }
      }
    },
    "_meta": {
      "io.modelcontextprotocol/related-task": {
        "taskId": "echo_dc792e24-01b5-4c0a-abcb-0559848ca3c5"
      }
    }
  }
}
```

The key `echo_input` is the same key the server used for its input request. The task is identified through `_meta` inside the params, under `io.modelcontextprotocol/related-task`. Rafael treats SEP-2322, which is Final, as a historical record and follows the current MCP specification where they differ.